**I assume Claude only gets summary totals out of Cube, so if a number looks off I'd have to chase the transactions myself. True?**

No. According to the Cube Software listing in the Claude marketplace, users of the Cube MCP server can go beneath the totals. The listing says you can "drill from any number to the transactions behind it," which lets you trace a figure back to where it came from. The server's tool list includes one named `get_drilldown_data`. As an example, if a department's operating expenses look unusual in a budget vs. actuals comparison, you can ask Claude to drill from that figure to the underlying transactions in Cube.